**Q: What's the line under the table in the Claude for Manufacturing daily production report that describes how quality was calculated? Does it always read the same?**

It states the quality convention, and the daily-production-report skill tells Claude to include it on every run as one line under the table. The wording depends on the plant's export:

- With a rework column: *quality = good ÷ (good + scrap + rework), first-pass yield.*
- Without one: *quality = good ÷ (good + scrap); no rework column, so first-pass yield could not be applied.*

The caveat belongs to the second case only. Printing "no rework column" against an export that has the column would be a false statement about the plant's data.